The automated tests for a plant-identification toolkit send one Claude request with a chosen processing location to every platform the toolkit supports. Its maintainer wants a model set that can be looped over everywhere without skip rules.

The feature under test is data residency, set through `inference_geo` on Messages API requests. Fourteen models are listed for it on all three platforms, namely the Claude API, Claude Platform on AWS and Claude Models on Google Cloud (Anthropic managed):

- Claude Fable 5.2, 5.1 and 5
- Claude Opus 5.6, 5.5, 5, 4.8, 4.7 and 4.6
- Claude Sonnet 5.6, 5.5, 5 and 4.6
- Claude Haiku 5.5

Claude Mythos models stay out of the shared loop. AWS lists none of them, and Claude Mythos Preview appears only on the Claude API.